Queue statistics for an environment's work arrive in Anthropic's TypeScript SDK as `BetaSelfHostedWorkQueueStats`, and the beta call that fetches them is `client.beta.environments.work.stats`. When the work entries themselves are wanted, typed as `BetaSelfHostedWorksPageCursor`, the call to make is `client.beta.environments.work.list`. Both are GET requests identified by an environment ID, not a work ID.

```ts
// GET /v1/environments/{environment_id}/work/stats
client.beta.environments.work.stats(environmentID, { ...params })

// GET /v1/environments/{environment_id}/work
client.beta.environments.work.list(environmentID, { ...params })
```